**Firewall planning for the host of a Claude Desktop SSH remote session**

Two destinations have to stay reachable from a machine that hosts SSH remote sessions for Claude Desktop on third-party (3P): the organization's inference endpoint and, where one is configured, its OTLP collector. Closing off the host's network completely would miss these requirements. They apply even when the app was deployed with the offline installer, which spares a Linux host from contacting `downloads.claude.ai` during setup but leaves those two connections necessary.